A grant-writing service runs one agent that finds funders and a second that reads their guidelines. Some handed-over links open and others do not.

Origin explains the difference. In a multiagent session on Claude Managed Agents (beta), `web_fetch` opens a URL received from another agent only if it reached that agent through an accepted source. A web search result's address or the text of a user message qualifies. A URL the first agent got from `bash` output or an MCP tool result does not.

A custom tool's result from a direct call is also an accepted source, unless marked `is_error: true`. It counts even if Claude wrote the text. If the service has a note-saving tool that repeats its input, a URL the first agent composed can come back in that result and become fetchable. Keeping `allowed_domains` set on `web_fetch` still limits the reachable sites.